The Message Batches API on Claude Platform retries requests for you when the key management service holding the workspace's customer-managed key (CMEK) can't be reached. It keeps doing so until the key is available or the batch expires. A CMEK is an encryption key that you hold in AWS KMS, Google Cloud KMS, or Azure Key Vault and attach to a workspace, with access through Enterprise Frontier Safeguards (beta) or Enterprise Data Controls.